**Q: I set `allow` on a plugin's MCP server in Claude Desktop and users still get prompted. What am I missing?**

The notes for Claude Desktop v6.28899.2 (2026-11-19) warned that `allow` in `managedMcpServers[].toolPolicy` or `orgPluginSettings[].tools[].permission` can leave the prompt on a plugin's MCP server that Claude Code runs.

If you set `allowedPluginMcpServers` or `deniedPluginMcpServers`, or set `isLocalDevMcpEnabled` to `false`, a computer's own Claude Code managed settings need no MCP server settings plus this entry, or the prompt stays:

```json
"parentSettingsBehavior": "merge"
```

Timing matters too. The prompt stays in tasks that were running when those two lists changed. It also stays while a served change to those lists, or a served policy that doesn't allow the tool, waits for a relaunch.